**Is there a tool that finds outdated prompt text?**

*I don't want to reread every prompt in our repo by hand after a Claude model change. Can something scan for leftovers?*

Yes. Claude Code ships with the Claude API skill, and that skill includes a command named `prompt-audit`. Start Claude Code and enter:

```text
/claude-api prompt-audit
```

The command goes through your project's prompts and also the request code that calls the Claude API. It then reports which parts were written for a different model. That single command is the whole audit, so it is practical to run it now and again whenever you change models.